Claude Platform on AWS counts as a cloud platform where Enterprise Frontier Safeguards (EFS) user profiles are concerned. Like customers on any other cloud platform, its customers should ask their account team before they create any user profiles. The reason is scope: the path in which one user profile covers a whole application, skipping the eligibility check and the eligibility mark, is for Claude Platform.